Jun has written an order-tracking service that works on his laptop, and now it has to run on the company's cluster. He doesn't know which packaging and pipeline pieces are expected. His company uses Eksplane, an AWS/EKS platform, and the Eksplane plugin from the Claude marketplace includes the `onboard-app` skill, which prepares an application to run there. Its scope is the Dockerfile, the workload Helm chart with its values, an ECR repository, and the paired CodeBuild image/release projects in `app_deploy`. Jun can treat those four items as his checklist. Once the service is prepared, shipping an actual release belongs to a different skill in the same plugin, `deploy`.